Leila has just registered a desktop application at her publishing house's identity provider so editors can sign in to Claude Desktop. She now has a page of identifiers and needs to know which one the app cannot do without, and what kind of registration it expects.

In Claude Desktop on third-party (3P), the identity provider is configured in the `inferenceIdpOidc` object, available since version 2.7032.0 and used when `inferenceCredentialKind` is `external-idp`. Its `clientId` attribute is a required string that holds the OAuth client ID of the desktop app registration. That registration is a public client that uses PKCE.

```json
{
  "inferenceIdpOidc": {
    "clientId": "<client-id>",
    "issuer": "https://<issuer>"
  }
}
```

Alongside `clientId`, Leila sets `issuer`, or sets `authorizationUrl` and `tokenUrl` instead.